**Choosing where a dream writes: new memory store or the input store**

When creating a dream with the Anthropic TypeScript SDK, a developer can decide whether the result goes into a fresh memory store or whether the store supplied as input is updated in place. That choice is made with `output_behavior`, which appeared in version 0.117.0 (2026-08-13). Releases from 0.111.0 (2026-07-10), where support for dreaming began, up to 0.116.0 came before this option.